**Forum thread: "My beta string matches the docs letter for letter and I still get a 400"**

*Question.* I call `POST /v1/messages` on the Claude API over raw HTTP. I pasted the beta name into the `anthropic-beta` header straight from the feature's documentation and compared every character. The response is still a `400`. Shouldn't the API either accept the name or ignore it?

*Accepted answer.* Spelling is one of two things that can cause this response. The Claude API returns a `400` with error type `invalid_request_error` when the `anthropic-beta` header holds an invalid beta name, and it also returns one when the name refers to a beta that your organization doesn't have access to. A real, perfectly typed name therefore fails just as a made-up one does if access is missing. You have ruled out a typo, so access is the next thing to look into.

On your second point, the API doesn't quietly drop a value it doesn't recognize. The request fails, and the error message offers two next moves: consult the documentation at platform.claude.com/docs, or try again without the header. The header is what enables beta features, so a retry without it goes without them, and that only helps if your call can do its job that way.

Check the Claude Platform release notes as well. Updates to beta features appear there, and a beta may be deprecated or removed. If this failure is affecting production, contact support at https://support.claude.com/.